**Finding out who disabled a telemetry destination**

When an OpenTelemetry destination stops receiving deliveries because it has been disabled, two questions follow: did a caller turn it off or did the API, and if it was the API, what was the cause? The Anthropic Terraform provider, currently in public beta, answers both on its `anthropic_telemetry_destination` resource. The answer is found in `state.disabled.reason`, which can be read but not configured. Since Terraform never modifies `state`, re-enabling a destination that the API disabled is done in the Console or through the API.